`allowed-tools` is the YAML frontmatter field that specifies which tools a Claude Code slash command can use. Its type is a string or an array, and its default is to inherit from the conversation. The command-development skill in Anthropic's plugin-dev plugin says to use it when a command requires specific tool access, and gives this example:

```yaml
---
allowed-tools: Read, Write, Edit, Bash(git:*)
---
```